"It isn't among the six missing things, so we're fine," says the lead developer of a birdwatching log for iOS 27. The team wants a Claude API option that they saw elsewhere, and they have compared it with the known gaps in Claude for Foundation Models, the beta Swift package that connects Claude to Apple's Foundation Models framework.

The conclusion does not follow. Six features are named as unavailable: prompt caching controls, stop sequences, batch processing, the Files API, token counting and beta headers. They are examples, and the list is not complete. Any Messages API feature that Apple's Foundation Models provider protocol cannot express is unavailable through the package, named or not.

The better check is whether the option appears in the package's public surface: the provider conformance plus types such as `ClaudeLanguageModel`, `ClaudeModel`, `AuthMode`, `ClaudeServerTool` and `ClaudeServerToolActivity`.